Lowering the token threshold for server-side compaction in the Claude Messages API means one question may have its history summarized several times. That is the setting where a custom summarization prompt helps most. With the threshold at 200,000 input tokens, as in the Claude Cookbook's agentic search harness, the gain shrinks, although the prompt remains cheap insurance. The prompt in question is the `instructions` field of the `compact_20260112` edit, used with the `compact-2026-01-12` beta.